An Owner at a bicycle-parts wholesaler has just helped register the team's new signing authority, and the engineer now needs the cluster to use it for claude.ai's link to the pricing server.

Under the "Your own CA" option of a Claude Enterprise MCP tunnel, the certificate authority (CA) goes to the stack's setup component through a Kubernetes Secret. In the Helm `values.yaml`, replace the `certificates` block with:

```yaml
certificates:
  caSecret: tunnel-ca
```

Then change to the directory holding the `ca.crt` and `ca.key` to deploy, and run:

```bash
kubectl -n mcp-tunnel create secret generic tunnel-ca \
  --from-file=ca.crt --from-file=ca.key
```

One cleanup step follows. Since this CA is new, its `ca.key` moves from the directory where it was created to the company's secrets manager. Had the engineer reused an existing CA, the step would be deleting the working copy of `ca.key`. The key in the Secret stays readable to anyone who can read the namespace's Secrets.